**I came across Salesloft while browsing Claude plugins. What does it actually do?**

Salesloft has a listing on the Claude marketplace, at claude.com/marketplace/plugins/salesloft, with the tagline "Query live data about deals, engagement, and pipeline". Its purpose is to give you access to your live Salesloft data directly inside Claude, so you can put a question about that data to Claude in conversation. The listing page carries an "Add to Claude" button. Note the word "live" in both the tagline and the description: the listing presents the integration as a way to reach the current data in your Salesloft account.